`ant beta:sessions create` starts a Claude Managed Agents session from the `ant` CLI. It takes an agent ID in `--agent` and an environment ID in `--environment-id`. Adding `--transform id --raw-output` reduces the output to the new session's ID, which a shell variable can hold. With the CLI pointed at a self-hosted server and with `AGENT_ID` and `ENVIRONMENT_ID` already set:

```bash
SESSION_ID=$(ant beta:sessions create --agent "$AGENT_ID" \
  --environment-id "$ENVIRONMENT_ID" --transform id --raw-output)
```